A backend developer's automated job must call an older internal service that logs in with a username and password. The filtering proxy adds the secret on the way out, but it sends a bearer token, which the service doesn't understand.

In `srt-proxy`, the standalone HTTP proxy in Anthropic's Sandbox Runtime (srt), credentials are grouped into named classes, and the class determines how one is sent. The flag `--basic-credential-class <names...>` names the classes that the proxy sends as HTTP Basic. The values of those classes are the base64 of `user:password`. Every other class goes as a bearer token, with one exception: the class `github` when sent to `github.com`. So the developer adds her service's class name after `--basic-credential-class` on the command line and makes sure that its value is the base64 encoding of the username, a colon and the password.